**Q: I'm an administrator on our self-hosted Claude Managed Agents server. I signed in as myself and made a scheduled deployment that uses a teammate's skill. It saved fine, yet every run gets refused. Shouldn't my admin rights cover this?**

Your administrator rights don't pass to the runs. The credential used to create a scheduled deployment determines what its runs can access. With a person's sign-in, the runs act as that person but get the default access of the `user` role, even when the person is an administrator.

A successful save doesn't show that the runs will work. If they need another person's subagent, skill, or memory store, the server saves the scheduled deployment and then refuses every run. Your teammate's skill falls under that rule. By contrast, runs of a scheduled deployment created with the server API key have an administrator's access.